**Working out which timer woke the agent**

An operations engineer named Beatriz has an agent with several timed jobs: a recurring inventory check and a few one-off reminders to look at something later. Her log shows that the agent started working, but she infers the trigger by comparing clock times.

The Claude Agent SDK for TypeScript lets a host, the app that drives the session, tell which one fired. Version 0.3.307 added `wakeup_source` to the `started` frame of `command_lifecycle` for a scheduled wakeup or task. For a wakeup, the frame also gained `scheduled_for`. The addition carries the capability name `lifecycle_wakeup_source_v1`.

Beatriz's app can read `wakeup_source` from each `started` frame and write it to the log. Her code should expect `scheduled_for` for wakeups only, since it was added for a wakeup and not for a scheduled task.